**How do I get the image or PDF that Claude received to appear before the prompt when I review a case?**

Declare it on that case's row in `results.jsonl`, the file where a `/claude-api hillclimb` runner appends one line per case per repetition. Add an `attachments` list naming the kind and the path:

```json
"attachments": [{"kind":"pdf","ref":"baseline/inputs/case_3.pdf","alt":"source doc"}]
```

The full report viewer places an input declared this way above the first user turn, so the reviewer meets the document before the conversation. For a picture, use `"kind":"image"`. Keep `ref` relative to the flow root. If you build the lite report, the attachment isn't rendered, and you open the file from its path yourself.